**Q: I thought LLM-as-judge had made hand-written checks unnecessary. Why not let a judge decide everything about my Claude coding agent's runs?**

A judge reading a coding transcript is grading the narration, not the result. For an agent that acts on an environment, whether the work succeeded is established by programmatic checks on the end state, such as tests passing and the diff applying cleanly. The LLM judge (a model that scores outputs) is a layer on top, either against a rubric or pairwise between two outputs. Use it only for taste dimensions that a check can't see: readability, minimality of the diff, or the quality of the PR description.